The `@path` notation of the Anthropic CLI (`ant`) refers to a file and places that file's contents inline in a Claude API request. It applies in two places. The first is a request body passed on stdin, which `ant` accepts as YAML. The second is the value of a structured flag. This is one of the ways in which `ant` differs from building requests with `curl` and hand-written JSON.